**The `/plugin` command's Installed and Errors tabs**

`/plugin`, run inside a Claude Code session, opens the plugin manager, and two of its tabs help when you develop a plugin. **Installed** lists your plugin, and the plugin's details show which components Claude Code found; components are parts such as skills, agents, hooks, and MCP servers. **Errors** lists whatever failed to load together with the reason. A typical entry is a path in the `plugin.json` manifest that doesn't exist.